# Messages that explain themselves: Claude Code 2.1.268

Several items in the Claude Code 2.1.268 release notes (September 10, 2026) concerned wording. In each case a message began carrying the detail its reader needed for the next step.

One of those readers was Claude itself. When auto mode denied an action, the message sent to Claude named the rule responsible. It also asked Claude to try a safer method and to finish unrelated work before stopping to ask the user.

Claude Tag, which is Claude working in Slack, gained a similar precision toward people. For a blocked action, Claude stated which of three things had stopped it: a permission check, its own decision to confirm first, or missing access. The same notes reported faster replies, because read-only lookups such as searching Slack, reading a thread and finding people ran at once instead of in sequence.

In Claude Code on the web, creating a routine from a conversation no longer ended in a bare confirmation when the routine had no connectors. Claude pointed out the absence and explained how to add them.

Three other notices changed as well. The "Usage credits required for 1M context" message added that credits enabled mid-session applied after Claude Code was restarted. The MEMORY.md truncation warning reported the number of lines cut and the place where the cut began. The startup notice "N MCP servers need authentication" announced each server a single time, where it had previously repeated at every launch.